**Comparison: code that ignores a message's role, in Python v2 and TypeScript v1**

The Anthropic SDK versions built for Claude API version `2026-10-21` give each message role its own type. `MessageParam` is now a union of `UserMessageParam`, `AssistantMessageParam` and `SystemMessageParam`, and the beta `BetaMessageParam` is split into three `Beta`-prefixed types in the same way. What goes over the wire has the same fields and values as before. Helpers that treat all roles alike draw complaints from type checkers in both languages.

In Python (`anthropic` 2.0.0), one such case is building a message. A dict whose `role` comes from a variable with several possible values fits none of the three types. Only type checking is affected, and branching solves it:

```python
def to_message(role: Literal["user", "assistant"], text: str) -> MessageParam:
    if role == "user":
        return {"role": "user", "content": text}
    return {"role": "assistant", "content": text}
```

In TypeScript (`@anthropic-ai/sdk` 1.0.0), a typical case is editing a message. The system type has narrower content than the other two: a string or text blocks, plus `tool_addition` and `tool_removal` blocks in `beta`. An image block in a system message therefore no longer compiles. Code that replaces or adds content blocks must test `role` first:

```typescript
const copy: Anthropic.MessageParam =
  message.role === "system" ? message : { ...message, content: blocks };
```

The same test is needed in TypeScript before reading `clear_at` or `output_config`. In `beta`, only the system type has those fields, and its `content` is optional.

Literals that name their role, such as `{ role: "user", content: "Hello, Claude" }` in TypeScript, type-check as they did, so most code stays untouched.